**Walkthrough: the stages of a verification with the Middesk plugin for Claude**

The Claude plugin marketplace on claude.com lists a plugin called Middesk, which brings business verification, orders, and instant risk signals from Middesk. These reach Claude by way of an MCP (Model Context Protocol) server hosted by Middesk, and the plugin's Middesk connector points to that server at mcp.middesk.com. Of the plugin's two components, lookup and verify, the one that carries out a verification is verify.

Suppose a user has a decision to make about a business and wants it verified through Middesk. The listing says that verify runs the verification "end to end", and it names four stages.

1. **Select the checks.** The component works out which checks the decision calls for, so the decision shapes the verification.
2. **Establish the business.** It either creates the business or finds it.
3. **Place the orders.** It places the orders, and it does so in the right sequence.
4. **Report.** It reports the result of the verification.

Two of the three offerings in the plugin's summary show up directly in these stages. Business verification is the purpose of the whole run, and orders are the subject of the third stage. The third offering, instant risk signals, is named in the plugin's overall description as also coming from Middesk through the same hosted server.